Personal connectors, meaning a member's own claude.ai connectors, can be used by Claude Tag in Slack channels as well. Claude Tag, the Claude app that works in Slack channels, uses them for that member's requests once the member allows it. No organization setting turns personal connectors off in channels entirely. For a healthcare organization, this means any claude.ai connectors members hold that the organization hasn't restricted must be counted among the tools that have to stay free of protected health information (PHI).